**Controlling when Claude Desktop re-fetches its configuration**

One hour is how long Claude Desktop caches a bootstrap server's response when the response says nothing about expiry. A server that wants a different re-fetch time supplies a Unix epoch timestamp in the optional number field `expiresAt`. The app picks the unit from the magnitude: below 10¹² means seconds, and 10¹² or more means milliseconds. This line is therefore interpreted as milliseconds, and it names the same moment as `1778700000` in seconds:

```json
"expiresAt": 1778700000000
```